Three spreadsheets were merged to make the answer key for a gardening advice assistant on the Claude API. A horticulturist typed one, a second was drafted by a model and then checked by staff, and a third is raw model output. After the merge, the rows all look alike.

The eval's ground truth, its set of expected answers, should carry a tag recording where it came from. There are three kinds: human-written, human-verified, and a model's outputs, with the tag naming which model. The developer asks the people who built each sheet and tags the rows accordingly.

The tag matters because reference-match scoring, which grades by similarity to the expected answer, favours the model that wrote the references. It rewards imitating that model rather than being right. With tags in place, the team can see which rows carry that bias before comparing models on them.